**Several of us share one computer login. If a colleague signs in to Claude Desktop after me, do they get my connected accounts, and do I lose them?**

Neither, in third-party deployments from Claude Desktop v2.26454.0 (2026-10-06). That release changed connectors on a computer login that several people share, so that each person kept their own built-in and OAuth connector sign-ins.

A different person who signed in started with their connectors disconnected, so your colleague would connect with their own accounts. The earlier person's sign-ins were kept for when they signed in again, which means that yours return the next time you sign in.